One-to-one DMs to Claude Tag in Slack run on the sender's own claude.ai account, not on a channel's setup, when the sender has connected a Claude account. Such a DM follows that seat's usual usage limits. It draws nothing from the organization's usage balance (the Owner-funded amount that pays for channel work), so the organization spend limit doesn't apply. The sender needs a seat that includes Claude Code or, on Enterprise, Cowork access on a **Standard** seat or a usage-based **Chat** seat. A DM from a member who hasn't connected an account can draw from the balance, for a limited time. Claude Tag requires a Team or Enterprise plan.